# Porting reference: Managed Agents environment settings from Python to Java, PHP, C# and Go

An environment in Claude Managed Agents stores the configuration of the sandbox where an agent runs. The feature is in beta under the header `managed-agents-2026-04-01`, on the Claude API, Claude Platform on AWS, and Claude Models on Google Cloud (Anthropic managed). ZDR (zero data retention) does not cover it, apart from self-hosted Managed Agents under Legacy ZDR, and session transcripts are kept until you remove them.

A small cloud environment in the Python SDK opens only package registries and code hosts:

```python
environment = client.beta.environments.create(
    name="python-dev",
    config={
        "type": "cloud",
        "networking": {"type": "limited", "allow_package_managers": True},
    },
)
```

Give each environment a unique, descriptive `name` so it can be distinguished from the rest. Any further host belongs in `allowed_hosts`, as in this config, which also permits MCP servers:

```python
config = {
    "type": "cloud",
    "networking": {
        "type": "limited",
        "allowed_hosts": ["api.example.com"],
        "allow_mcp_servers": True,
        "allow_package_managers": True,
    },
}
```

When translating these settings, use each SDK's spelling:

| Python | Java | PHP | C# | Go |
| --- | --- | --- | --- | --- |
| `allowed_hosts` | `allowedHosts` | `allowedHosts` | `AllowedHosts` | `AllowedHosts` |
| `allow_package_managers` | `allowPackageManagers` | `allowPackageManagers` | `AllowPackageManagers` | `AllowPackageManagers` |
| `allow_mcp_servers` | `allowMcpServers` | `allowMCPServers` | `AllowMcpServers` | `AllowMCPServers` |

The last row needs the most care, since PHP and Go capitalize all of `MCP` while Java and C# write `Mcp`. A port is also an occasion to audit the host list: the recommended setup is `limited` with explicit hosts and no more access than the agent requires.